A developer working on a museum's virtual-tour app wants to try the camera on a real Android phone. He plugs the phone into his laptop, but the laptop does not list it.

He is building with the Zoom Video SDK in Flutter, and the Zoom plugin for Claude, in Anthropic's knowledge-work-plugins repository, covers physical-device connection problems in its Flutter troubleshooting guide. The tool involved is ADB, the Android Debug Bridge, which connects a development computer to an Android device. This command lists the devices it sees:

```bash
adb devices
```

If the list is empty, the guide says to verify two things: that USB or Wireless debugging is enabled, and that the phone trusts the host, meaning the computer. Since he is using a cable, he checks that USB debugging is on and that the phone trusts his laptop, then runs the command again.